**Flashcards: forced tool calls and JSON replies in the Claude Messages API**

**Card 1.** *Which request value makes Claude Haiku 5.5 call `get_weather`?*
The `tool_choice` parameter, which controls tool calling, takes type `tool` and the tool's name:

```json
{ "tool_choice": { "type": "tool", "name": "get_weather" } }
```

It works because Claude Haiku 5.5 accepts forced calls.

**Card 2.** *Name the models where that value fails.*
There are eight: Claude Sonnet 5.5 and 5.6, Claude Opus 5.5 and 5.6, Claude Mythos 5.1 and 5.2, and Claude Fable 5.1 and 5.2. They answer type `tool` with a 400 error, and they do the same for type `any`, which forces a call to one of the provided tools.

**Card 3.** *Which thinking setting removes forcing on every model?*
Manual extended thinking, written `thinking: {"type": "enabled"}`. With it, set `tool_choice` to `auto`, where the model decides, and explain in the prompt when the tool applies.

**Card 4.** *You need the reply in a fixed JSON shape. What do you use?*
Structured outputs. The JSON schema goes in `output_config.format`, next to `"type": "json_schema"`, under the key `schema`.

**Card 5.** *Write the setting for an object with one required string, `city`.*

```json
{"output_config": {"format": {"type": "json_schema", "schema": {"type": "object", "properties": {"city": {"type": "string"}}, "required": ["city"], "additionalProperties": false}}}}
```

**Card 6.** *Where does that JSON appear, and when can you rely on it?*
Look in the response's last `text` block, after confirming that `stop_reason` is `end_turn`. Under a different stop reason, the JSON might be partial or might not be there at all.